**Q: When a Claude Code spend limit gets created, does the Compliance API tell me anything about the limit itself, or only that it happened?**

It can include details. The `workspace_member_spend_limit_created` activity, which `GET /v1/compliance/activities` returns when a per-member or workspace-default Claude Code spend limit is created, has these fields describing the limit:

- `limit_action`, a string giving the action taken when the limit is reached
- `limit_usd`, a number
- `workspace_id`, the tagged ID of the workspace

All three are optional and can be null, so handle activities in which any of them is missing. The activity also has an optional `account_id`, which is the user's tagged ID, or null when the limit is the workspace-wide default.